The `policy-monitor` skill, part of the privacy-legal plugin in Anthropic's claude-for-legal repository, looks for places where a privacy policy no longer matches practice, but it does not read email or Slack for informal decisions. What it reads for decisions is limited to structured outputs saved to the configured folder, such as privacy impact assessments (PIAs), reviews of data processing agreements (DPAs) and triage results.